Hana, a data scientist, has been writing "please think carefully" into her prompts in the hope that her agent spends more work on each step. Managed Agents in the Claude API offers a direct setting. When she creates the agent with Create Agent (`POST /v1/agents`, in beta, with `managed-agents-2026-04-01` in the `anthropic-beta` header), she can pass `model` as a config object and set `effort`, which determines how hard Claude works on each inference call.

The field takes a bare level string:

```json
{"name": "stats-checker", "model": {"id": "claude-opus-5-5", "effort": "high"}}
```

It also takes an object whose `type` holds the level:

```json
{"name": "stats-checker", "model": {"id": "claude-opus-5-5", "effort": {"type": "high"}}}
```

Hana chooses the string because it is shorter. The `high` level favors reasoning depth.